**Losing tabs, addresses, and sign-ins after signing out**

With AWS SSO or an API key, Claude Desktop on third-party (3P) can't determine the user's identity from the sign-in. Signing out of the app in such a case removes the **Browser** pane's sign-ins and cookies, along with saved tabs and visited addresses. A second event also erases the saved tabs and addresses: an admin turning the feature off. That feature is the built-in browser, which provides the pane in tasks and Code sessions.